**Newcomer questions about Claude Cowork**

These answers reflect the June 2026 advice of Austin Lau, growth marketing lead at Anthropic, on Claude Cowork, the workspace in the Claude desktop app for delegating work to Claude.

**Do I need a technical background?**
Lau says no. Coding skills are not required, and neither is knowing what an "agent" is or how to build one.

**What kind of job does it suit?**
He aims it at non-technical knowledge work, and lists emails, decks, spreadsheets, docs, meetings and requests for summaries.

**I have a spreadsheet problem. Which workspace do I open?**
That depends on whether you are asking or delegating. VLOOKUP and INDEX MATCH are spreadsheet lookup formulas. In Lau's example, asking how to VLOOKUP something belongs in chat. Having every VLOOKUP in your spreadsheets changed to INDEX MATCH belongs in Claude Cowork.

**And preparing for a review meeting?**
The split is the same. Chat is the place to ask what a business review meeting should cover. Claude Cowork is the place to have three months of meeting notes in a Google Drive folder read and turned into a QBR (quarterly business review) deck using your template.

**What do people most often get wrong?**
According to Lau, the most common mistake is staying in chat for everything, so that the difference Claude Cowork can make is never felt.

**Should everything move to Claude Cowork, then?**
That is the opposite mistake in Lau's account. Someone who brings one-off questions to Claude Cowork ends up waiting around for an answer chat would have given in five seconds.